**Citations work on my exported reports, but a scanned newsletter gets none, even with `"citations": {"enabled": true}`. Bug?**

That outcome follows from a limit of the Claude API citations feature: Claude can't cite images. For a PDF, the API extracts the text and chunks it into sentences, and citations point at that text. Your exported reports contain text content, so there is something to cite. A PDF that is a scan of a document with no extractable text holds only page images, which leaves nothing citable.

Switching between base64, URL and Files API `file_id` delivery doesn't change this, because the limit concerns what the file contains. If you have the newsletter's wording as text, you can send it as a plain text document, which supports citations.